Because a Claude API response with thinking on may or may not start with a `thinking` block, Python code finds tool calls by filtering on `block.type == "tool_use"`, not by position. Every call found gets an answer referencing `block.id`, and the answers travel in a `user` message right after the untouched assistant turn:

```python
messages = [
    {"role": "user", "content": "What's the weather in Paris?"},
    {"role": "assistant", "content": response.content},
    {
        "role": "user",
        "content": [
            {"type": "tool_result", "tool_use_id": block.id, "content": "72°F"}
            for block in response.content
            if block.type == "tool_use"
        ],
    },
]
```

Those answer objects are `tool_result` blocks.